**Calling Claude from a Rust service**

Olga is adding ticket summaries to a support backend written in Rust. When she asked Claude Code for help with the Claude API earlier, she got cURL commands, and she translated them into hand-written HTTP requests herself.

The `/claude-api` skill in Claude Code now handles her language. Version 2.1.352 (December 17, 2026) added Rust to the skill, so that in Rust projects Claude uses the Anthropic SDK for Rust instead of suggesting cURL. She opens Claude Code in her Rust project and runs:

```
/claude-api
```

She can then ask for the summary feature, or ask Claude to replace her hand-written requests with the Rust SDK. If cURL suggestions still appear, `claude --version` tells her whether her install predates 2.1.352.